A Google Cloud project with automation that removes buckets, grants, or custom roles isn't suitable for the bucket that holds a workspace's Sealed Safety Data, so choose a project without it. Have the Google Cloud CLI and Terraform ready as well, with Terraform at version 1.9 or newer. These are prerequisites for customer-owned storage on Google Cloud Storage in Enterprise Frontier Safeguards (EFS), which is in beta.